The labels `pod-security.kubernetes.io/enforce=restricted` and `pod-security.kubernetes.io/enforce-version=latest` go on the namespace that hosts Claude Managed Agents sandboxes on Kubernetes, and together they hold every pod in it to the restricted Pod Security Standard. The `cma-sandboxes` Helm chart does not create this namespace, so you create and label it yourself before installing:

```sh
kubectl create namespace cma
kubectl label namespace cma pod-security.kubernetes.io/enforce=restricted pod-security.kubernetes.io/enforce-version=latest
```